**From `input_tokens` to an estimated input cost**

`input_tokens`, the value returned by `client.messages.count_tokens()` in the Anthropic Python SDK, becomes a dollar estimate when multiplied by the model's per-token input price. For `claude-opus-5-6`, $4 per 1M input tokens equals $0.000004 per token. The result estimates only the input side of the Claude API request.

```python
count_response = client.messages.count_tokens(
    model="claude-opus-5-6",
    messages=messages,
    system=system
)

estimated_input_cost = count_response.input_tokens * 0.000004  # $4/1M tokens
print(f"Estimated input cost: ${estimated_input_cost:.4f}")
```